**AWS STS `GetWebIdentityToken` in Claude API federation**

`GetWebIdentityToken` is the AWS STS API that returns an AWS-signed OIDC token asserting the caller's IAM identity. In Workload Identity Federation (WIF) for the Claude API, an AWS workload calls it with `https://api.anthropic.com` as the audience and passes the result to the Anthropic SDK's federation credentials. The SDK option that receives it is `identity_token_provider` in Python, with equivalents in other languages. Where that option takes a token provider, the SDK calls STS again on each refresh.